**Decision guide: using Anthropic's Small Business plugin before any tool is connected**

Every skill in Anthropic's Small Business plugin works with zero connectors, which are links to outside tools. The plugin's connector map lists the fallback for each one.

**If the owner is unsure what to connect,** `smb-onboard` fits. It can use every connector, requires none, and falls back to an interview that recommends what to connect. The other three "Build & meta" skills also require nothing. `build-agent` optionally uses whatever it builds against, and `build-connector` optionally uses Emergent and Zapier. `brand-style` can read the business's website via WebFetch, can work from a plain-words brand description, and applies the house default if the owner skips it.

**If the owner has no CRM,** `crm-autopilot` supplies a built-in spreadsheet CRM. Connecting HubSpot, Monday.com, Salesforce or Zoho CRM later opens its connected path, where Calendar, Notion, RingEx Chat, Trello and Zoom are optional.

**If the job is a proposal,** `proposal-builder` takes uploads and returns DOCX or PDF. Its connected path requires Google Drive or Microsoft 365. Apollo, Atlassian, Canva, DocuSign, Notion, Trello and Zoom are optional, as is a ledger or a payments connector for pricing history and the deposit invoice.

**If the job is a grant or RFP,** `grant-rfp-writer` works from a document upload plus web search. It has the same Google Drive or Microsoft 365 requirement when connected, and its optional connectors are DocuSign, Calendar and Trello.

**If the owner prefers a command,** which is a chain of skills, three can begin with no connector. `/monday-brief` has no gate and degrades gracefully. `/report-pack` accepts a CSV in place of any one data connector, and `/restock` accepts a CSV in place of Shopify or Square.